more-gohighlevel-tools is the skill in the Workflow Builder for GoHighLevel plugin that works outside workflows. It reads or changes any other part of GoHighLevel and shows everything MakeBox can do there. According to the plugin's Claude marketplace listing, it is meant to be used when no other installed skill fits, always before the first tool call.